# Decision guide: Compliance API or OpenTelemetry export?

Two Claude Platform features give visibility into activity, but they expose different things. The Compliance API additions below return content from a Claude Enterprise organization. OpenTelemetry export sends traces to your observability platform.

| You want | Use | Status |
|---|---|---|
| The standing instructions that each member saved | Compliance API user preferences endpoint | Beta, Claude Enterprise organizations |
| Chats from the unified Claude experience | Compliance API chat endpoints | Beta, Claude Enterprise organizations |
| A Claude Docs document as a Word file | Compliance API download | Beta |
| Traces of Messages API requests or Claude Managed Agents sessions | OpenTelemetry export | Beta |

**Saved instructions.** Since October 15, 2026, one endpoint returns the text that each organization member saved as **Instructions for Claude** in claude.ai and as **Global instructions** in Cowork:

```text
GET /v1/compliance/organizations/{org_uuid}/user_preferences
```

Authenticate with the Compliance Access Key that you already have. The call needs the `read:compliance_user_data` scope.

**Chats and documents.** The chat endpoints began including chats from the unified Claude experience on October 8, 2026, and they also accept your existing Compliance Access Key. Downloading Claude Docs documents in Word format arrived on the same day.

**Traces.** When the goal is to follow requests or agent sessions in your own monitoring tools, choose OpenTelemetry export, launched October 14, 2026. It works with spans, the units that make up a trace. SDK-side spans are emitted by the Claude SDK in seven languages: Python, TypeScript, C#, Go, Java, PHP, and Ruby. API-side spans require a setup step, which is adding an OpenTelemetry destination in the Claude Console.